**Q: My MCP server exposes PNG files as resources. Can I base64-encode them and put the string in the resource's `text` field?**

Don't. In the Model Context Protocol (MCP) schema version 2026-07-28, the `text` field of `TextResourceContents` must only be set when the item can actually be represented as text, and binary data doesn't qualify. Binary items belong in `BlobResourceContents`, whose `blob` field is a base64-encoded string representing the item's binary data:

```json
{
  "uri": "file:///example.png",
  "mimeType": "image/png",
  "blob": "iVBORw0KGgoAAAANSUhEUgAAAAEAAAABCAYAAAAfFcSJAAAADUlEQVR42mNk+M9QDwADhgGAWjR9awAAAABJRU5ErkJggg=="
}
```

Both types require `uri` and accept an optional `mimeType`. They differ in the payload field: `text` for textual items, `blob` for binary ones such as your PNGs.